# Design note: two ways to configure the Claude Code sandbox

Claude Code's `sandbox` setting runs commands in a sandbox, and the same object can appear in a team's repository or in an organization's managed settings. The two examples below serve different aims.

**Team version.** Committed in `.claude/settings.json`, this one fits the sandbox to a project's build:

```json
{
  "sandbox": {
    "enabled": true,
    "filesystem": { "allowWrite": ["/tmp/build"] },
    "network": { "allowedDomains": ["registry.npmjs.org", "*.example.com"] }
  }
}
```

Commands are sandboxed, `/tmp/build` is writable, and the npm registry and example.com are pre-allowed.

**Organization version.** Deployed by administrators in `managed-settings.json`, this one fixes the boundaries:

```json
{
  "sandbox": {
    "enabled": true,
    "failIfUnavailable": true,
    "allowUnsandboxedCommands": false,
    "network": {
      "allowedDomains": ["registry.npmjs.org", "github.com"],
      "allowManagedDomainsOnly": true
    }
  }
}
```

Three keys appear only in the second example:

| Key | Effect |
|---|---|
| `"allowUnsandboxedCommands": false` | A command the sandbox blocks never retries outside it |
| `"allowManagedDomainsOnly": true` | Users can't add domains, so the network stays limited to npm and GitHub |
| `"failIfUnavailable": true` | Claude Code doesn't start when the sandbox fails its startup check |

The last row has an exception. In an Anthropic-hosted environment, `failIfUnavailable` does not stop Claude Code from starting.

Placement matters when copying these keys. `failIfUnavailable` and `allowUnsandboxedCommands` sit directly inside `sandbox`, while `allowManagedDomainsOnly` sits inside `network`, beside `allowedDomains`. Neither example is a recommended policy, so replace the directories and domains with the ones your own builds use.